**Output token count and time to finish (Claude API)**

The output token count of a Claude API response is one of the settings a developer can work on to reduce latency. Output tokens are what the model generates, and the count covers thinking as well as the visible reply. Generation is sequential, one token after another, so each token left unwritten is removed from the time to finish. The direction of the effect is known, but its size in seconds varies with the model, the workload, traffic load, time of day and the network. Cutting output changes what the model writes, so the change has to pass an eval, meaning a test set that scores quality.